A grocery-delivery service keeps one setting called "AWS model name" for its substitution assistant, on the assumption that anything hosted on AWS names Claude Fable 5 the same way. A second team is about to deploy through a different AWS offering and copies the value.

One setting is not enough, because three AWS platforms give Claude Fable 5 three different model IDs:

| Platform | Model ID |
| :---- | :---- |
| Claude Platform on AWS | `claude-fable-5` |
| Amazon Bedrock | `anthropic.claude-fable-5` |
| Amazon Bedrock (bedrock-runtime) | `global.anthropic.claude-fable-5` |

The service should store the ID per platform. Outside AWS there is a single form: the Claude API, Microsoft Foundry and Claude Models on Google Cloud, both Google managed and Anthropic managed, all take `claude-fable-5` with no prefix.